About 10 seconds is the typical time it takes for new billing to stop once you take a test user off a Linked billing app on Claude Platform (beta). The affected requests are those billing organizations whose connections that person approved. Expect two possible failures: a `401 authentication_error` can occur when the request carries the access token of an ended connection, and the refusal otherwise is `user_profile_billing_not_authorized`.